**Before and After a Client Meeting with the Financial Advisors Plugin**

The Claude marketplace listing for the Financial Advisors plugin illustrates its uses with example prompts, several of which contain sample client names. Five of the prompts can be arranged by when an advisor would make the request.

*Ahead of an annual review.* The Estate Brief example asks for a summary of a family's estate paperwork in advance of the yearly meeting: "Summarize the Johnson family's estate documents before their annual review".

*On the day of a scheduled review.* Pre-Meeting Prep is shown readying the advisor for an appointment on the calendar. Its example prompt is "Prep me for my 2pm review with the Nguyen family".

*Once the meeting is over.* Post-Meeting Follow-Up is asked for two pieces of writing from the same day's meeting, an email recapping it and notes for the CRM, the advisor's customer relationship management system. The example reads "Draft the recap email and CRM notes from today's meeting with Sarah Chen".

*Before an email goes out.* The Compliance Check example concerns a message that has been written but not yet sent: "Review this client email for compliance issues before I send it". No client is named in this prompt, and the advisor remains the one who sends the email.

*At the end of the year.* Tax Brief is illustrated with a request covering one household: "Put together a year-end tax brief for the Martin household".

Johnson, Nguyen, Sarah Chen and Martin are sample names in the listing's prompts.